**Parallel agents give me more output, but I'm worried about it being wrong or incomplete. Does Anthropic's orchestration mode example do anything about quality?**

Yes. The example builds a multiagent mode on the Claude API around a custom `Workflow` tool that runs subtasks as parallel agents, and that tool's description offers the model three quality patterns:

- **Adversarial verification:** after a first wave of agents reports, a second wave tests those findings against the source material.
- **Completeness critic:** a single agent is assigned to look for whatever the rest overlooked.
- **Multiphase sequencing:** understanding, design, implementation and review each get their own workflow call, and the model reads the results of one phase before starting the next.

The first pattern addresses your worry about wrong findings, and the second addresses gaps.